Suppose a user reopens last Tuesday's conversation with an agent and wants to try a different approach from the middle of it while keeping the original. The Claude Agent SDK supports this by letting an app fork the stored session at whichever point the user picks and continue the fork through a live `query()` call. Python apps need `claude-agent-sdk` 0.1.51 or later, the version that introduced session management functions.